`case 404` in a switch on `apierr.StatusCode`, where `apierr` is the Claude API Go SDK's `*anthropic.Error`, handles a bad model ID or a bad resource. The matching API error type is `not_found_error`, which also covers an unknown endpoint and a model that is not available to the organization. This status is not retryable.

```go
if errors.As(err, &apierr) {
    switch apierr.StatusCode {
    case 404:
        // bad model ID / resource
    }
}
```